**Which tool merges or splits PDFs**

For combining several PDFs in Python, pages are added to a writer with `writer.add_page(page)`. Splitting works by writing one page per file. The quick reference table in the research-agent demo's `pdf` skill (anthropics/claude-agent-sdk-demos) picks pypdf as the best tool for both jobs. When the merge happens on the command line instead, the same table picks qpdf, with the command form `qpdf --empty --pages ...`.

```python
from pypdf import PdfWriter, PdfReader

writer = PdfWriter()
for pdf_file in ["doc1.pdf", "doc2.pdf", "doc3.pdf"]:
    reader = PdfReader(pdf_file)
    for page in reader.pages:
        writer.add_page(page)

with open("merged.pdf", "wb") as output:
    writer.write(output)
```